**Q: Am I right that the engine behind Contract Reasoning runs on my own computer rather than as a hosted service?**

Yes. In Anthropic's Claude for Healthcare plugin, the engine of the Contract Reasoning skill is a local MCP server that ships with the plugin at `servers/documents/src/index.mjs`. It runs on your machine, owns the database and the document extraction, and handles every read and write through its typed tools.

The server makes no network calls of its own. There is one caveat: liteparse, the extractor that performs OCR (text recognition on scanned pages), downloads a tesseract language file the first time its OCR is used.